**Four beliefs about self-hosted Claude Managed Agents on Docker Compose, corrected**

*"Anything in `.env` reaches the server."* It doesn't. The server container gets only the variables named in the `environment:` list of the `cma-server` service in `docker-compose.yml`. A credential needs its name in that list and its value in `.env`. A credential that is a file also has to sit beside `docker-compose.yml` and be mounted through a line in the `x-server-mounts` list, such as `- ./gcp-key.json:/etc/cma-server/gcp-key.json:ro`. The path that follows the first colon is where the container sees the file, and it becomes the variable's value in `.env` or the value of the setting that names the file.

*"A restart picks up every change."* Running `docker compose restart cma-server` from the directory of the settings file, `compose.config.yaml`, applies edits to that file. It leaves `.env` unread, so a change there calls for `docker compose up -d`. A restart also succeeds when the server fails to start, and the real check is `healthy` in the output of `docker compose ps cma-server`.

*"Variables win, so they are the safe way to override anything."* The order is real: variable over file, file over default. On this stack, though, a variable for a setting that belongs in the file can make `docker compose up` fail and leave the server down when the file depends on that setting. Set one only where the documentation tells you to. The startup log reveals where a value came from, for example `server.addr=0.0.0.0:8400 (file)`, and it prints `***` for a secret.

*"Every teammate must request access separately."* Access is requested from the Anthropic account team, but a member of a Claude Console organization that has it already just signs in to the Claude Console and switches to that organization.